`stop_reason: "refusal"` and `stop_reason: "max_tokens"` mark two cases in which Claude API structured outputs, the feature that holds a response to a JSON schema, may not deliver usable JSON. The first means that Claude declined for safety reasons, and the output may not match the schema. The second means that the response hit its token limit, so the output may be incomplete. For the token-limit case, the fix is to increase `max_tokens`.